Starting fresh is one of two options when a context window is cleared during a long Claude agent task; the other is compaction, where the harness compacts the existing context so work can continue. Starting fresh means giving Claude a brand new context window. It is worth considering because Claude's latest models (Claude 4.6 and later are among the current ones) are extremely effective at discovering state from the local filesystem, and in some cases that ability is preferable to compaction.